A Claude Code answer that starts and then breaks off can be reported in several ways. A dropped connection gives `Connection lost mid-response`, a sleeping machine gives `Your computer went to sleep mid-response`, and a stall gives `Response stalled mid-stream`. Other wordings are `The response stream was malformed`, `Part of the response never arrived` and `Server error mid-response. The response above may be incomplete.` Even those that name the connection or the computer are classed as server errors.